To help its analytics agent resolve ambient references and ask better clarifying questions, Anthropic feeds it a company knowledge graph built from indexed docs, roadmaps, decision logs and the organizational structure. Without that understanding, the data team says, an agent responds to the literal question and misses the intent, unaware for example that two teams define one term differently or that "the Q2 launch" means a particular product. "How Anthropic enables self-service data analytics with Claude" (June 3, 2026) calls this layer business context, the one most teams skip and the authors underrated longest.